**Our Python repo is big. My understanding is that Pyright was built with speed in mind and should cope with a large codebase if we add the Pyright LSP plugin to Claude Code. Have I got that right?**

Yes, that matches what the plugin's listing in the Claude marketplace claims. It says Pyright "is designed for performance and can efficiently analyze large Python codebases", and it calls Pyright Microsoft's high-performance Python static type checker. The same listing says the Pyright LSP plugin provides real-time type checking, error detection and code intelligence for Python projects of any size. The analysis is static, meaning Pyright checks types without executing your code.